**Decision Guide: Choosing a Target Level for Claude Cowork**

New teams exploring Claude Cowork most commonly ask Anthropic some form of "where do I even start?" Anthropic's most useful answer, by its own account, is a five-level adoption ladder, and the ladder comes with a rule for setting goals: the job of a deployment is to get every user one level higher than they are now and to pave the path upward.

**If people only ask questions,** they are at Level 0. They connect Slack or Drive, pose a question and read the answer, for example a summary of what a Slack channel decided that week. Anthropic says that almost everyone is here and that it is a perfectly fine position on day one. The target is Level 1, having Claude build something new.

**If people already build outputs with Claude,** the target is Level 2, turning a task into a skill. A skill is a single markdown file that performs the same task the same way on each run. Anthropic illustrates it with a /variance-analysis skill that knows a team's tables, thresholds and the CFO's preferred format.

**If people have skills,** the target is Level 3, bundling and scheduling them.

**If skills already run on schedules,** the target is Level 4, a plugin for every department. Sales, Legal, Finance and Marketing each run a curated bundle that an admin provisions.

**If the plan calls for Level 4 within weeks,** it can be relaxed. Anthropic states that nobody needs to reach Level 4 in the first month.